Almost nobody writes code at a talent agency on Claude Enterprise. Agents chat with Claude, upload files, and run Cowork sessions. The agency's developer wants a daily per-person view and fears that any available reporting counts only programming work.

User activity data in the Claude Enterprise Analytics API is broader than that. It gives per-user daily metrics for chat, namely conversations, messages, projects, files, and artifacts. It also covers Chat and Cowork unified, which brings Cowork's features into claude.ai chat, with chat activity and Cowork sessions, as well as other Claude products. Claude Code is one more category, with sessions, commits, pull requests, lines of code, and tool actions.

To fetch the data, the developer calls endpoints under `https://api.anthropic.com/v1/organizations/analytics/` with an Analytics API key, which the primary owner creates in claude.ai with the `read:analytics` scope.